Ravi asked Claude to generate an HTML status page and show it to him. In the preview, the embedded widgets from his team's web tools were missing, links didn't follow, and once content appeared it showed him as signed out.

Claude Desktop v6.28899.2 (2026-11-19) changed local file previews in Code. If Claude opened the file, it loads web content and follows links only after the user chooses Load web content or opens the file themselves. Ravi can take either step. The signed-out state is expected, because sites that an HTML or SVG file embeds or calls show as signed out. The same release also stopped Claude from running code in a PDF, picture or video, and Claude only looks at PDFs.